`config.json` is the alternative to the plain-text `config.txt` file in the Zoom plugin's Meeting SDK Linux reference (partner-built, in anthropics/knowledge-work-plugins). It has seven keys. `remote_url` points to an auth endpoint, and the flags `useJWTTokenFromWebService` and `useRecordingTokenFromWebService` are strings, not JSON booleans. The example uses placeholder values:

```json
{
  "meeting_number": "1234567890",
  "token": "YOUR_JWT_TOKEN",
  "meeting_password": "abc123",
  "recording_token": "",
  "remote_url": "https://your-auth-endpoint.com",
  "useJWTTokenFromWebService": "false",
  "useRecordingTokenFromWebService": "false"
}
```